`/escalate` is the command in the Customer Support plugin for Claude that builds escalation briefs. It applies when an issue needs attention from engineering or product. The plugin, found in the Claude marketplace, packages such an escalation with three things: the full context, the reproduction steps and the business impact.

```
/escalate
```